Drivers type the wording of a confusing parking sign into a phone app and ask whether they can leave the car there now. They are idling at the curb, so the developer wants quicker, cheaper replies from Claude Haiku 5.5 and plans to stop the model from reasoning altogether.

Claude Haiku 5.5 permits that, under one condition. At `high` effort or below, this setting turns thinking off:

```
thinking: {"type": "disabled"}
```

The better control for this goal is the `effort` parameter, which is optional and trades response quality against speed and cost. It works with adaptive thinking, the default mode in which Claude Haiku 5.5 determines when and how much to think. The developer can leave adaptive thinking on, set `effort`, and compare answers on a sample of signs with stacked time limits before choosing a level.